The `/new-sdk-app` command in the agent-sdk-dev plugin requires a version lookup before the Claude Agent SDK is installed. Claude is told to find the latest version using WebSearch or WebFetch, or by checking the package page: https://www.npmjs.com/package/@anthropic-ai/claude-agent-sdk for TypeScript and https://pypi.org/project/claude-agent-sdk/ for Python. It must inform the user which version it is installing, always use the latest stable versions of dependencies, and verify the installed version once installation is done.